Three situations can make a replayed thinking block fail in the Claude API, and each has its own label. A Claude Fable 5.2, Claude Mythos 5.2, Opus 5.6, Sonnet 5.5+ or Claude Haiku 5.5 block arriving from another account yields `organization_binding_mismatch`. Moving the conversation to a model unable to read the block yields `model_binding_mismatch`, and your code is not at fault. Altering earlier history yields `prefix_binding_mismatch`. These labels are the `reason` values in `input_transformations`, returned under the beta header `thinking-binding-controls-2026-08-01`.